**Q: Switched structured output format on turn 5 of a Claude API conversation. Is my prompt cache still good?**

No. Changing the structured outputs format partway through a conversation invalidates the prompt cache. Structured outputs is the feature that enforces a response shape from a schema, and the prompt cache is what lets repeated prompt prefixes be reused. Losing it costs time, since uncached input tokens add to time to first token. If the format you switched to is a new or changed schema, there is a second delay as well: the one-time wait while it compiles. Where latency matters, choose one format that works for the whole conversation and leave it unchanged.